**Q: Our secrets aren't in AWS or Google Cloud. We use a different secret manager. Can Claude Code's self-hosted Agent Proxy still use them?**

Yes, through files. The self-hosted Agent Proxy reads only two secret managers itself: AWS Secrets Manager and Google Cloud Secret Manager. For any other one, write a script that runs as root and copies each secret into a file on the proxy's VM.

Then point the proxy's secrets file at those files. Each entry in the secrets file has a `material` field naming where its value comes from, so use `file:` with the path, such as `file:/run/agent-proxy-secrets/<id>`. The proxy reads a `file:` value on every request, so updates apply without a restart. In Kubernetes, use your own sync to keep a mounted Secret current in place of the root script.